Access from Anthropic to a bucket that a customer holds under Enterprise Frontier Safeguards (EFS) on Amazon S3 works by role assumption. The IAM roles live in the customer's AWS account, with names like `anthropic-efs-${RoleDigest}-ingest`, where RoleDigest is the stack's 20-character identifier. Every assume-role call has to originate in Anthropic's AWS organization, which `aws:PrincipalOrgID` checks, and has to supply both the external ID of the stack and an accepted source identity. The callers on Anthropic's side are the `anthropic-storage-broker-*` roles in AWS account `804820989669`.